Lena runs infrastructure for a logistics company. Some deployment pull requests sit open for weeks, and she doesn't want a month-old green result to count on merge day. In Claude Approvals, the `max_age` field of a rule's `verdict` sets how long an evaluation's results count. She adds it in `.claude/approvals.yml`:

```yaml
# under rules
  - purpose: "Infrastructure results count for one week."
    paths: ["infra/**"]
    verdict: { claude: comments, seats: 2, max_age: 7d }
```

The value is a whole number followed by `s`, `m`, `h`, or `d`, and it can range from `1m` to `83d`. A day and a half is written `36h`, because `1.5d` isn't a whole number. Once the time has passed, the **Claude Approvals** check fails with the title **Results are older than the policy allows**. A teammate who sees that title on an old pull request is seeing `max_age` at work.